Tomás, a data engineer, moved one task from the cloud onto his workstation. His own hooks now fire and his MCP servers are available, but Claude doesn't seem to recall a preference it saved last week, and the work paused overnight.

All three observations follow from how Projects in Claude Code (public beta on Pro, Max, Ultra, Team, and Enterprise plans) run a thread, meaning one task's session, through Remote Control. Such a thread differs from a cloud thread in these ways:

* It uses that machine's files, tools, MCP servers, and Claude Code settings, including hooks and permission rules, in place of the project's cloud environment.
* It starts with the project's instructions, but the project's memory files aren't loaded.
* It runs only while the computer is awake with Remote Control on.

Tomás can add the missing preference to the project instructions, which apply to every thread from the start.